**Specification: an internal capacity dashboard for Claude on Google Cloud**

This dashboard serves teams that call Claude Models on Google Cloud (Anthropic managed). It gathers by API what the Claude Console shows on screen.

**Data sources**

| Panel | API | Console page for cross-checking |
|---|---|---|
| Rate limits | Rate Limits API | **Rate limits** (`platform.claude.com/spending/rate-limits`) |
| Usage | Usage and Cost Analytics API (beta) | **Usage** |
| Cost | Usage and Cost Analytics API (beta) | **Cost** |

Calls authenticate with Google Cloud credentials, since this offering doesn't support API keys. Among the three predefined IAM roles, only `roles/claude.admin` permits the usage and cost calls.

**Requirement 1: label rate limits as read-only.** Anthropic manages them, and the Rate Limits API is for reading them.

**Requirement 2: show growth beside volume.** The organization is also subject to ramp limits, which cap how fast its token usage on a model can grow. Plot the change in usage per model, so that a sharp climb is visible.

**Requirement 3: never copy the tier from the badge.** The **Rate limits** page shows **Custom tier** to all organizations on this offering. The badge is expected and says nothing about which usage tier applies.

**Requirement 4: alert ahead of the spend limit.** A spend limit that the organization sets itself makes requests return the spend limit error once it is reached. Two properties shape the alert threshold:

- The limit tracks spend at list prices, before discounts, so discounted totals understate progress toward it.
- Recent usage can take a few hours to count toward it. Requests can continue to succeed after the limit is passed, and the organization pays for that usage.

The spend panel carries a note stating both points.